**Q: Will `!status` in Claude Tag tell me what Claude is working on right now?**

No. The note you get from `@Claude !status` neither describes the task nor quotes the conversation. It begins with a heading that identifies its scope, which is this thread, this channel, or this DM, and then reports Claude's status in that place. In a thread it can look like this:

```text
Claude in this thread
I'm still working in this thread (started 6m ago).
• Muted: no (mute with `!mute`)
```

From that example you learn that Claude is still working, that it began six minutes ago, and that the thread isn't muted. Only you can see the note.